Login is typically handled internally when an Android app starts a Zoom Contact Center video channel, unlike Chat and ZVA channels, which call `login()` first. The Zoom plugin's Contact Center Android SDK lifecycle guide therefore gives video two steps. The app sets whichever preview and auto-join options it needs, and it then launches the channel with `fetchUI()`:

```
fetchUI()
```